# Decision Guide: Does the "Opus 5.5 for Work" Webinar Match What You Need?

Anthropic's on-demand webinar "Opus 5.5 for Work" introduces Claude Opus 5.5. The webinar page announced the model's availability and presented it as the most capable Opus model Anthropic had for everyday work. The questions below match common goals to the topics Anthropic lists for the session.

**Do you want to know what changed since the earlier model?** One listed topic is the set of improvements that Claude Opus 5.5 makes over Opus 5.0.

**Are you considering Opus 5.5 as the model you use every day?** The webinar explains how to use Claude Opus 5.5 as your "daily driver," which is the page's phrase for a model used for regular, day-to-day work.

**Are you deciding how much to ask of Claude?** A separate topic covers how to set ambitious goals with Claude.

**Would you like to see a project carried from start to finish?** The session works through a real project with Claude Opus 5.5 in three stages:

1. The project begins with data analysis.
2. It moves on to writing a doc with a teammate.
3. It ends with presenting the work in slide format.

A yes to any of these questions means the webinar lists your topic. The featured speakers are Amelia Pedone, Nathan Wu and Nicholas Lin, all of Anthropic.